Ines, a game developer, has both `ANTHROPIC_MODEL` and `CLAUDE_CODE_EFFORT_LEVEL` exported in her shell profile. In a Claude Code session she types `/model` and the switch works. She then types `/effort`, expecting the same, but the level from her variable stays in charge.

Claude Code has no universal ranking between environment variables, command-line flags and in-session commands; each feature defines its own. These two features run in opposite directions:

- **Model:** the `--model` flag and the `/model` command win over `ANTHROPIC_MODEL`.
- **Effort:** `CLAUDE_CODE_EFFORT_LEVEL` wins over the `--effort` flag and the `/effort` command.

To control effort by flag or command, Ines removes the export from her profile, clears it in the current terminal, and relaunches, since shell variables are read at startup:

```bash
unset CLAUDE_CODE_EFFORT_LEVEL
claude
```